**Worked example: a codebase explorer with helper sub-agents**

*Goal.* Configure a breakout agent in Anthropic's Agent SDK workshop (`anthropics/agent-sdk-workshop`, Python) that explores a project and reports what it found in readable prose.

*Picking tools.* Codebase exploration is the purpose of the `code` tool category. It can read from any directory and contains three tools. Applying the workshop's naming pattern, `mcp__<category>__<tool>`, gives their full names:

- `list_files` is `mcp__code__list_files`
- `read_file` is `mcp__code__read_file`
- `search_code` is `mcp__code__search_code`

*Picking sub-agents.* Sub-agents are pre-built helpers, each with one role. The workshop supplies six, and all of them run on haiku. Here is how each measures against the goal:

| Sub-agent | Role | Enable? |
|---|---|---|
| `summarizer` | Condenses long content into key points | Yes, for long files |
| `writer` | Polishes rough notes into clean prose | Yes, for the report |
| `classifier` | Categorizes or routes items | No, nothing to route |
| `researcher` | Gathers info on a focused question | No, it needs `knowledge` at minimum |
| `verifier` | Fact-checks specific claims | No, it needs `knowledge` |
| `procedure_runner` | Walks through checklists step by step | No, it needs `ops` |

*Result.* The relevant lines of the breakout's `config.py` are:

```python
TOOL_CATEGORIES = ["code"]
SUBAGENTS = ["summarizer", "writer"]
```

Neither chosen sub-agent depends on a tool category, so `code` alone is enough here. Adding `researcher` or `verifier` later would mean adding `"knowledge"` to `TOOL_CATEGORIES` in the same edit.